**Authentication requirement for Claude Code artifacts**

Claude Code artifacts, the live pages Claude Code publishes to claude.ai, need a session backed by a claude.ai account. In the CLI or the desktop app, you sign in with this command:

```text
/login
```

Claude Tag sessions need no sign-in step. Sessions that use an API key, a gateway token, or a cloud-provider credential cannot publish artifacts.